Transcripts in a fleet dispatch console grow all shift, while Claude kicks off route optimizations that send updates later. The developer wants shorter conversations on the Messages API without giving up those background jobs.

The jobs are async tool calls, and their running and late results rule out the `compaction` parameter of compaction on demand. Compaction at a token threshold fits instead: it is a `context_management` edit, and it works with async tools.

One exception applies. If `messages` contain a `compaction` block that compaction on demand returned, the API rejects compaction at a token threshold on that request. In that case the developer can get the `compaction` parameter back by turning the async calls into ordinary calls: end each running call, replace its first result with one final result, and remove its late results. Those edits invalidate the prompt cache from the first edited message on.